**Can we just accept 30-day retention and run Claude Opus 5.6 in GovCloud?**

No. In AWS GovCloud (US), Amazon Bedrock offers Claude Opus 5.6 only with zero data retention, so turning on retention isn't a path to the model there. Access goes to customers who are eligible for Enterprise Frontier Safeguards.

Eligibility is the condition, and setup isn't part of it: you don't set up Enterprise Frontier Safeguards to get this access. To learn whether your particular account can use Claude Opus 5.6 in AWS GovCloud (US), ask your AWS account team.